**Can an anti-bullet prompt still allow a top-five ranking?**

*Hey all. I like the idea of pushing Claude toward prose, but users sometimes ask my app to rank options. Would Anthropic's sample `<avoid_excessive_markdown_and_bullet_points>` prompt block that?*

No, a requested ranking is one of its two exceptions. The list rule in that sample says:

```text
DO NOT use ordered lists (1. ...) or unordered lists (*) unless: a) you're presenting
truly discrete items where a list format is the best option, or b) the user explicitly
requests a list or ranking
```

Outside those cases, the prompt tells Claude to incorporate items naturally into sentences and never to output a series of overly short bullet points. Be aware that, depending on the model, this degree of strictness can hold back structure your content actually needs.